**Q: What should I think about before adding options to a new helper in the Anthropic TypeScript SDK?**

The CLAUDE.md of anthropic-sdk-typescript, where a helper is hand-written public code built on the generated client, gives option design rules, three of which matter at this stage. First, there is one way to do each thing, so don't add a second option or function that does what an existing one already does. Second, an option name can't change after release, so get it reviewed before the helper ships. Third, if two settings can contradict each other, look for one setting with more values that removes the contradictory state.